**Raising the effort level in a running TypeScript session**

To adjust a setting such as the effort level, which controls how much work Claude puts into responses, while a TypeScript Claude Agent SDK session with streaming input is underway, pass the key as it is written in a settings file. That key is `effortLevel`, whereas the options object's field is `effort`. The method accepting these keys at runtime is `applyFlagSettings()`, and its reference gives the schema and shows which keys actually take effect mid-session.

```typescript
// session is the object returned by query()
await session.applyFlagSettings({ effortLevel: "high" });
```